**Q: My understanding is that a Claude skill for producing on-brand slides or documents can work without any external tools. Correct?**

That's correct. Anthropic's "The Complete Guide to Building Skills for Claude" puts such skills in its document & asset creation category, which requires no external tools and uses Claude's built-in capabilities. These skills produce consistent, high-quality output, including documents, presentations, apps, designs and code. They rely on embedded style guides and brand standards, template structures that keep output consistent, and quality checklists applied before finalizing.

The guide's real example is the frontend-design skill, whose description begins "Create distinctive, production-grade frontend interfaces with high design quality." It also points readers to skills for docx, pptx, xlsx and ppt.